**An Owner's account may be hijacked. Do we archive all our MCP tunnels?**

*One of our Claude Enterprise Owners may have been phished. Nothing suggests our clusters or keys were touched. Is archiving every tunnel the safe move?*

That isn't what the compromise response calls for. When an Owner's account is the only thing that could be compromised, check each tunnel first. Archive a tunnel only if it has an unknown certificate or token.

If no tunnel has one, stop there and tell the engineer who runs the tunnel stack. If some do, the later steps, including token revocation and stopping the stack, apply only to the archived tunnels. Archiving is permanent and requires adding connectors again with new URLs.